The product manager at a young construction-software startup has a long list of feature ideas and no clear way to choose among them. His team keeps arguing from guesses about what users want, and he is looking for a case where someone decided differently.

A Code with Claude session on claude.com offers one through CrossBeam, an AI permit review system. According to the session description, every feature of CrossBeam traces to a recorded conversation with a domain expert, meaning someone who knows the field firsthand. The session presents this as the "listen first" method for knowing what to build.

Applied to his list, the CrossBeam standard becomes a question for each idea: which recorded expert conversation does it come from? The description also says that CrossBeam's builder, a personal injury lawyer with zero coding background, took the system to production city pilots.